Thirty days after the last dose is how long adverse event monitoring runs for a participant who has stopped a study intervention, with a longer period for devices and long-acting agents. That participant keeps attending visits on the Schedule of Activities, keeps undergoing primary and secondary endpoint assessments, and completes an end-of-treatment visit. Where survival is an endpoint, collection of survival status carries on, and the eCRF (electronic case report form) records why the intervention was stopped. These post-discontinuation procedures are set out by the clinical-trial-protocol skill in Anthropic's GitHub repository anthropics/healthcare.